**Debugging ran out of road. How does support trace a credit that failed?**

*I compared bodies and headers for my Claude fallback credit retry and still can't explain the result. I was going to paste the error text into a ticket.*

Send request IDs, and send two of them. Fallback credit (beta, header `fallback-credit-2026-07-01`) always involves a pair of calls: the request that was refused and returned a token, and the retry on another model that tried to redeem it. Support asks for the request ID of the refusal together with the request ID of the retry.

If you haven't yet, you can also send the token with `mode: "best_effort"` in a test and read `reason` in the response, though that request is billed.